Two engineers at a brokerage disagree about their Claude ticket-sorting prompt. Amara feels her rewrite reads better, Tom prefers the original, and they have been settling such arguments by trying a handful of tickets and trusting their gut.

The Claude Cookbook classification guide stresses empirical evaluation in place of intuition: run each version against labeled test data and record accuracy at every step. Its Python notebook (published May 19, 2024, with the model set to `claude-haiku-5-5`) did this on 68 tickets, reporting about 70% for a simple prompt, 94% after adding RAG (retrieved similar examples), and 97% after adding chain-of-thought (reasoning before the label). The measurements showed exactly which techniques added value and by how much.

Amara and Tom can label a test set, score both prompts on it, and repeat the measurement after each change.